**The `content_sha256` precondition**

`content_sha256` is a precondition type for memory updates in Claude Managed Agents memory stores, a beta feature that persists agent information across sessions. It provides optimistic concurrency: the update is conditional on the stored content hash, so it does not overwrite a concurrent write. In the Python SDK, pass a `precondition` with `type` set to `"content_sha256"` and the hash from the memory you read, here `mem` in `store`.

```python
client.beta.memory_stores.memories.update(
    memory_id=mem.id,
    memory_store_id=store.id,
    content="CORRECTED: Always use 2-space indentation.",
    precondition={"type": "content_sha256", "content_sha256": mem.content_sha256},
)
```